Three pieces of text make up the system prompt in the Ruby request below: a role description, a style guide and a product manual. To use Claude API prompt caching on it, each piece becomes a text block hash in the `system_:` array, and only one placement rule needs remembering: the marker goes on the final block. That marker is the `cache_control` key, set to `{ type: "ephemeral" }`.

```ruby
client.messages.create(
  model: :"claude-opus-5-6",
  max_tokens: 16000,
  system_: [
    { type: "text", text: role_description },
    { type: "text", text: style_guide },
    { type: "text", text: product_manual, cache_control: { type: "ephemeral" } }
  ],
  messages: [{ role: "user", content: "How do I reset the device?" }]
)
```